**What's the right way to spot a tool call block in C# these days?**

In v13 of the Anthropic C# SDK, compare against an enum member. A union class is one that can hold any of several variants, such as `ContentBlock` or `RawMessageStreamEvent`. Its `Type` was a `JsonElement` in v12 and is now an `ApiEnum<string, T>`, where `T` is an enum with one member per variant, such as `ContentBlockType`.

```csharp
// v12
if (block.Type.GetString() == "tool_use") { }

// v13
if (block.Type.Value() == ContentBlockType.ToolUse) { }
```

When you need the text itself, call `block.Type.Raw()`. It returns the underlying string even for a value that has no enum member in your SDK version.